Signals and exit codes have to pass correctly between a self-hosted runner and Claude Code even when a wrapper script stands between them. In Claude Code self-hosted environments, a Team and Enterprise public beta, a configured wrapper launches instead of the binary at every session start, and resumed or requeued sessions count as starts. The script therefore finishes by using `exec` to hand control to the runner's pinned binary. Its location doesn't need to be written into the script, because the runner supplies it as `CLAUDE_RUNNER_CLAUDE_BIN`:

```bash
#!/bin/sh
# per-session setup goes here
exec "$CLAUDE_RUNNER_CLAUDE_BIN" "$@"
```